**An Admin API key cannot fetch a service account**

An Admin API key is the wrong credential for reading a service account (a named non-human identity in an organization) by ID through the Claude API. What works is an OAuth access token granted the `org:admin` scope, sent as the bearer value of the `Authorization` header. This requirement belongs to `GET /v1/organizations/service_accounts/{service_account_id}`, the beta endpoint known as Get Service Account, so a script that calls it needs such a token in place of the key.